**Worked example: a venue picker built as an MCP App carousel**

A developer wants Claude users to book a venue for a team dinner. An MCP App, an interactive interface that appears within the Claude conversation, is a good fit. MCP Apps work best for tasks the user can finish in the conversation, and booking is one of the tasks with a clear start and end, along with ordering and scheduling. The results are also information the user can act on immediately.

**Picking the layout.** Venues are comparable items, so the developer chooses an inline carousel, which places items side by side for users to swipe or scroll through horizontally. Location or venue options are a standard use, as are product listings, search results and media galleries.

**Choosing how many.** The search returns twenty venues. A carousel should hold 3-8 items so that it stays scannable, and the developer shows six.

**Filling each card.** Every card gets an image, a title and up to 3 lines of metadata. Here the lines are neighborhood, capacity and cuisine. A card may have 1 optional CTA (call to action), so "Book" is the only button. All six cards share the same dimensions and the same visual hierarchy.

**Tuning for mobile.** Carousel cards on mobile are optimized for horizontal swipe. The developer puts "Book" in the lower portion of each card, where a thumb can reach it, and sizes the row so that the next card peeks into view and signals that the row scrolls.